**Q: New to this. What does "fine-tuning" actually do to a language model, and is there a downside?**

Fine-tuning takes a language model that has already been pretrained and trains it further on additional data. As a result, the model begins to represent and mimic the patterns and characteristics of that new dataset. This makes the technique useful for adapting a model to a particular domain, task, or writing style.

The caution is that you need to think carefully about which data you use and how it might affect the model's performance and biases. For context, Claude has already been fine-tuned to be a helpful assistant, and the Claude API does not currently offer fine-tuning.